**Decision guide: choosing a source of truth for each artifact**

Teams that adopt Claude Academy's AI-native SDLC playbook produce Markdown artifacts with Claude Code, such as `spec.md` and `plan.md`. Their existing process probably tracks artifacts already: work items in Jira, requirements in a dedicated tool, designs in Figma, approvals with a change board. Those systems are hard to displace, because auditors and regulators accept them and other teams depend on them. The playbook's rule is to name one system the source of truth for each artifact and let the others hold a copy or a link. The answer may differ from one artifact to the next.

**Choose the repo** when the organization is engineering-led. The Markdown artifacts are the authoritative record, and the legacy system references files within commits. This can be one of the cleanest configurations, since every record lives in one tool with one timestamp authority.

**Choose the legacy system** when Jira, ServiceNow or the requirements tool should stay authoritative. The Markdown files are then working copies. Claude reads the record at the start of the session and writes the outcome back through a Model Context Protocol (MCP) connector, within the same session that produced the spec or plan.

**Choose linkage** when the transition is just starting. It is the minimum bar: all artifacts note the record ID, and all legacy records contain the commit SHA of the Markdown file. This option leaves two sources of truth.